**`CLAUDE_CODE_RESTORE_CONFIG_FROM_BACKUP`**

`CLAUDE_CODE_RESTORE_CONFIG_FROM_BACKUP` is a setting added in Claude Code 2.1.348. It affects what `claude -p` does on finding that the file `~/.claude.json` is damaged. With the setting in place, `claude -p` restores the file from its newest good backup instead of exiting. The restore happens only when the setting has been set.